A ShipBob merchant whose account spans several channels and fulfillment centers may want Claude to see current data from all of them. Live access to orders, inventory, products and shipments, across each channel and fulfillment center on the merchant's account, is what the ShipBob connector provides. It appears in the Claude marketplace under the name ShipBob, with an "Add to Claude" link.